**What credentials work for a Messages API request that goes through an MCP tunnel? My key is org-wide, if that matters.**

An organization-scoped Developer API key works, provided you set the `anthropic-workspace-id` header to the tunnel's workspace. MCP tunnels on Claude Platform (research preview) connect a workspace to private Model Context Protocol (MCP) servers, and you must make the request in the workspace where the tunnel was created. Three other credentials are accepted:

- a CLI sign-in token for that workspace
- a Workload Identity Federation token for that workspace, carrying the `workspace:inference` or `workspace:developer` scope
- a Developer API key scoped to that workspace